**Q: My computer use agent used to send big screenshots and Claude just shrank them. After moving to `computer_toolset_20260801` they're refused. Bug?**

That is the intended behavior. With `computer_toolset_20260801` or the browser use equivalent, `browser_toolset_20260801`, a screenshot over the model's image limits is rejected when you return it as a `tool_result` (the block carrying tool output back to Claude). Earlier computer tool versions downscaled it like any other image.

Whichever version you run, resize the screenshot first, then scale Claude's coordinates back to your screen. The limits are a 2576 px long edge and 4784 visual tokens for Claude 4.7 and later models, and 1568 px and 1568 tokens for all others. For the return trip, use `x_original = x * original_width / resized_width`, and likewise for y.